**Troubleshooting the Rust MCP chatbot client**

These entries cover the Rust client from the Model Context Protocol (MCP) tutorial "Build an MCP client" (docs version 2026-07-28), which relays tool calls between Claude and an MCP server.

**A query fails with "ANTHROPIC_API_KEY is not set".** The `request_model` helper, which sends each request to Claude, looks up that environment variable every time it is called. Make the variable available to the client process.

**Requests go to an unexpected host.** Check whether `ANTHROPIC_BASE_URL` is set. That variable replaces the base URL so that the client can target a local stand-in. Unset it, and the client returns to the `ANTHROPIC_API_BASE` constant.

**The output shows `[name failed: ...]`, yet the query continued.** This behavior is intended. When the MCP server rejects a call, the client sends Claude a `tool_result` block with `"is_error": true` and the content `Tool call {name} failed: {error}`, which gives Claude a chance to read the message and try another approach.

**The answer ends with `[Stopped after ... tool-use turns]`.** The loop used up its `MAX_TOOL_TURNS` rounds while the last reply still requested tools. Those final requests were not executed, though the text of that reply was kept.

**A line such as `[name returned 3 items]` appears.** It is not an error. The client adds it when the result's `structured_content` field, data meant for direct use by the application, is a JSON array.

**Non-text output from a tool never reaches Claude.** An MCP result's `content` can mix block types, and this client forwards only the text blocks, joined with newlines. The filter responsible is:

```rust
.filter_map(|block| block.as_text().map(|text| text.text.as_str()))
```